Fatima administers Claude for Excel for a retail chain that connects through Amazon Bedrock. For the first rollout phase she wants Claude to skip running scripts on remote machines, yet she worries that switching this off would stop it from editing spreadsheets at all.

It wouldn't. In the Claude for M365 add-ins, the `code_execution` slug of the `disabled_features` configuration key removes only server-side code execution, where Claude runs Python in a sandbox outside the user's device. Attached files then stay in the add-in, which reads them there. Two things are unaffected: web search, and the code that Claude runs in the add-in to read and edit the open document.

For an org-wide setting she uses the manifest parameter:

```text
disabled_features=code_execution
```

To vary it per user, a bootstrap endpoint can return the key as a JSON array instead.